# Questions about what reaches Anthropic from Claude Desktop on 3P

**Does turning off telemetry keep conversations away from Anthropic?**
That depends on the inference provider, not on the telemetry settings. In Claude Desktop on third-party (3P), four providers deliver conversation content to Anthropic-operated infrastructure whatever you turn off: Microsoft Foundry, the Claude API, Claude Platform on AWS, and Claude Models on Google Cloud (Anthropic managed).

**Where do Slack messages go?**
The device connects to Slack without going through Anthropic, whether users signed in with Anthropic's Slack app or with your organization's own. Once Claude reads or writes a Slack message, though, that message is conversation content and travels to the inference provider. With one of the four providers above, it therefore reaches Anthropic-operated infrastructure.

**Can usage counts still leave a device that has every connection-disabling key set?**
Yes, if the app gets its configuration from the Enterprise Admin Console. As long as the organization keeps **Report desktop usage to this organization** switched on, usage analytics counts go to `api.anthropic.com` every few minutes during use.

**Does using the Claude API without a static key add a connection?**
Sign in with Claude Console, the optional feature used for the Claude API when no static key or credential helper is in place, adds one.

**What about importing from claude.ai, or the built-in browser?**
Both are optional and both connect to Anthropic when turned on. The import does so only while the user signs in to claude.ai and fetches an export in the import wizard. The browser does so for its site safety check.